`~~knowledge base` is how files in the Engineering plugin, from the anthropics/knowledge-work-plugins repository, refer to the Knowledge base connector category. As a placeholder, it means whatever knowledge base tool the user connects. Notion is the MCP server that the plugin includes for the category, and the plugin's CONNECTORS.md lists three other options beside it: Confluence, Guru and Coda.